**`$.ui.place` in Claude Code mods**

`$.ui.place` is the call a Claude Code mod (a plugin whose code hooks into Claude Code events) uses to add a row to the transcript in the terminal. A row is a single line that lands after the latest message. As the conversation continues, the row remains where it was put. Claude doesn't see the row, so its content is for the person at the terminal. The call requires Claude Code v2.1.314 or later.